**I store a Managed Agents session's start time from `session.status_run_started` and restart the job myself on `session.status_rescheduled`. Both look flaky. Why?**

Both rest on a misreading. `session.status_run_started` fires on every transition to `running`, so a session that goes idle and runs again emits it again and overwrites your stored time. For the first start, keep the earliest payload `created_at`, which records when the event occurred. The `webhook-timestamp` header times the delivery attempt instead.

`session.status_rescheduled` means that a transient error occurred and the session is already retrying automatically. Launching a replacement job at that point duplicates a session that is still going. Log the event and let the retry proceed. The end of the session, on completion or on error, is reported by `session.status_terminated`.